**Claude Sonnet 4.6 as the cutoff for regional endpoints**

Claude Sonnet 4.6 marks the boundary for regional endpoints on Claude Models on Google Cloud (Google managed). A regional endpoint, one addressed by a single region name like `"us-east5"`, serves Claude Sonnet 4.6 and earlier models only. Newer models, such as Claude Opus 5.5 or Claude Haiku 5.5, are called through the global endpoint with the region value `"global"`, or through a multi-region endpoint with `"us"` or `"eu"`.